Two people hit the same Claude Code error in one week: `Marketplace "claude-community" is registered from an untrusted source`. Mei, a student, wants her add-ons working again. Olu, an open-source maintainer, publishes his own catalog and chose that name before Anthropic reserved it.

A marketplace is a catalog Claude Code installs plugins from, and a name reserved for official Anthropic marketplaces works only with an `anthropics` GitHub repository. The fix depends on the role.

Mei, as a user, removes the marketplace in her shell:

```shell
claude plugin marketplace remove claude-community
```

She then adds it again from the official `github.com/anthropics` repository.

Olu, as the publisher of a third-party marketplace, can't keep the name. He has to rename his marketplace and ask his users to re-add it from his source.